An analyst tool for a weather-data startup has an agent install plotting libraries, clean a dataset and save charts. Every follow-up question starts with a setup script that reinstalls everything, since the developer assumed the workspace is wiped whenever the agent stops.

Claude Managed Agents (beta) checkpoints a session's sandbox, the environment holding the agent's files and tools, when the session goes idle. The checkpoint is a saved copy of the full sandbox state: the filesystem, the installed packages, and any files that the agent created. A follow-up `user.message` event sent to the same session can therefore build on the cleaned dataset and the libraries already installed.

The limit is time. Sandbox state is preserved for 30 days counted from the sandbox's creation, and after that a resumed session begins from a fresh sandbox, where the setup is needed again.